**Subprocesses inherit the Claude Code sandbox's path limits**

If a sandboxed command in Claude Code goes on to start `npm`, `terraform`, or `kubectl`, that child process is held to the same read and write limits as the command that launched it. The reason is the point of enforcement, which is the operating system's sandbox boundary and therefore covers every subprocess. The limits themselves come from the path lists in the `sandbox.filesystem` setting.